Standing instructions for a Ruby chess-commentary bot travel as system messages, and a small helper file lists the SDK constants related to them. After the upgrade the developer must decide which of those names moved and which can be left alone.

Ruby SDK v2, for Claude API version `2026-10-21`, gives a system message a content constant of its own. It is `Anthropic::SystemMessageParam::Content`, or `Anthropic::Beta::BetaSystemMessageParam::Content` for beta messages. These take over from the removed `MessageParam::Content` and `BetaMessageParam::Content` when the message is a system one. The `ClearAt` constant moved to the beta system class too:

```ruby
# Removed
Anthropic::Beta::BetaMessageParam::ClearAt

# Use instead
Anthropic::Beta::BetaSystemMessageParam::ClearAt
```

Lines that refer to the `Role` enum modules can stay, because v2 keeps those modules.